**What to tell the user after an MCP App download request**

After asking Claude to save a file, an MCP App faces three outcomes. Claude may have started the download, which the result reports as `isError: false`. The download may not have finished, reported as `isError: true`, and the user should be told so. Or no result may arrive because the promise rejected, in which case the app catches the error and inspects it. A timeout is one such rejection, and the dialog can stay open afterward with a working **Download** button, so the app shouldn't claim that nothing was saved. All three outcomes come from `app.downloadFile`.